**Review: a Docker Compose teardown script for a Claude Enterprise MCP tunnel**

A colleague submitted this script to cover the host side of removing an MCP tunnel:

```bash
docker compose down
sudo rm -r data
```

**Comment 1: stop the client first.** The stop command for a Compose install is `docker compose stop tunnel-client && docker compose down`, run from the install's deployment directory.

**Comment 2: other projects and the schedule are missed.** Run `docker compose ls -a`. Each additional project from this directory needs the same stop command, with `-p <name>` following both occurrences of `docker compose`. Any daily renewal of the install also has to come off the host's schedule.

**Comment 3: the relative path is risky.** Give the full path to `data/`, so that other directories of that name are protected.

**Comment 4: the two actions belong to different steps.** Removal goes in this order: remove connectors, stop the stack, archive the tunnel, delete credentials. Each finishes before the next, so an Owner or Primary Owner must revoke tokens and archive in claude.ai between these lines. Split the script:

```bash
# Step 2, after the Owner removes the connectors
docker compose stop tunnel-client && docker compose down
```

```bash
# Step 4, after the Owner archives the tunnel
sudo rm -r /path/to/mcp-tunnel/data
```

**Comment 5: one host is not enough if there are more.** Both parts run on every install, each with its own name and directory. Deleting the credentials is what keeps a new install from picking up the old certificate authority, and credential backups should go once no install uses that authority.